A wedding-planning app needs an assistant that drafts seating charts. Its developer expects to open a conversation by sending a model name and some instructions in a single call, and cannot find anywhere to begin.

Claude Managed Agents starts one step earlier. An agent is a persisted, versioned configuration that holds the model, system prompt, tools, MCP servers and skills. A session is a stateful interaction with that agent, and it references the agent by ID. No session can start without an existing agent, so every flow begins with `POST /v1/agents`:

```json
{
  "name": "Seating chart drafter",
  "model": "claude-opus-5-6",
  "system": "Draft seating charts from the guest list."
}
```

The developer sends this once and keeps the returned ID. Each couple's session then goes to `/v1/sessions` with that ID and an environment, the template used to provision the container where tools run.